**If a vendor has "Inc." in its name, the tax-season-organizer example just takes it off the 1099 list, correct?**

No, it keeps the vendor on the list. In the year-end 1099 worked example of the tax-season-organizer skill in Anthropic's Small Business plugin, a name that suggests a corporation earns a note, and the payee stays as a 1099-NEC candidate. Spark Digital Inc., paid USD 6,000 in the 2024 sample data, is marked likely corp-exempt because of the "Inc." Apex Web Solutions, paid USD 15,200, is marked as possibly a corporation because of "Solutions." The example does not assume the exemption for either one. Its summary counts two payees as needing a corporation exemption review, and the accountant's checklist asks for each exemption to be confirmed.